Six documentation pages and one API reference page were captured when Zoom's Meeting SDK material for Unreal was crawled for the Zoom Claude plugin. The lone API reference page is a consolidated mapping page, published at https://marketplacefront.zoom.us/sdk/meeting/unreal/MSDKUnrealSDKreferencedocs.html. These counts make up the crawl coverage snapshot in the Unreal Reference Map, kept under `partner-built/zoom-plugin` in anthropics/knowledge-work-plugins.